**Q: Someone on my team may have typed in prices by hand. I believe the TRES pricing export analysis would list those assets. Does it?**

It does. In the TRES Finance plugin for Claude Code, the `tres-report-analyzer` playbook for the Asset Fiat Values report (`DAILY_ASSET_PRICING`) tells Claude to list any assets whose Price Source is "manual", meaning manually overridden prices.

The rest of the `raw_data` checklist covers the date of the export, the number of unique assets with pricing, the largest price swings within the 24-hour period (max vs. min for the same asset), and missing hours in the hourly data. Claude is also told to compare prices across platforms, because the same asset on different platforms should have similar prices.